**Staging rate limits: closer to dev or to prod?**

*We've made Development, Staging and Production workspaces for our Claude API app. I throttled staging as tightly as dev, since neither serves customers. Reasonable?*

Move staging toward production. In an environment-based split on Claude Platform, the limits follow the job of each workspace:

| Workspace | Job | Limits |
| --- | --- | --- |
| Development | Testing and experimentation | Lower rate limits |
| Staging | Pre-production testing | Production-like limits |
| Production | Live traffic | Full rate limits, with monitoring |

Lower limits belong in development. Keep in mind that a workspace limit can hold a workspace below the organization's limits but can't raise them, and organization-wide limits always apply even when workspace limits add up to more.